**When Claude has to read or change data in your product**

Suppose Claude needs to look up records in your product or take actions there for a user. The way to provide that is to build and host a remote MCP server, add OAuth sign-in if its tools work on each user's own account, and point your Claude plugin at it. The plugin piece that does the pointing is the MCP connector. A plugin is the package developers build for people who use Claude.